`slide-templates.md`, the content mapping reference in the pitch-deck skill of Anthropic's anthropics/financial-services repository, covers the case where the available data exceeds what a pitch deck template accommodates. It lists four options: include the most relevant or most recent data points, summarize or aggregate where appropriate, add footnotes that reference the additional available data, or recommend expanding the template if the data is critical.